Sealed Safety Data that couldn't reach a failed customer-owned Amazon S3 bucket has a deadline under Enterprise Frontier Safeguards (EFS, in beta). On Claude Platform, Anthropic deletes whatever it hasn't recovered about 72 hours after that data was sent. The time can be shorter on Claude Platform on AWS, which is why customers there should tell their Anthropic account team as soon as they notice a failure.